**Where a new Claude profile keeps its data on Windows**

Finding a profile's data in a third-party (3P) deployment of Claude Desktop depends on the profile's age and the installed version. Profiles that already existed were not moved by v7.37095.0, and the Microsoft Store version was excluded from that 2026-11-24 change. For a new profile on Windows Server 2022 or Windows 10 from 21H2 onward, the data went outside the app package, into `%LOCALAPPDATA%\Claude-3p`.